**`needs repro` (MCP SDK status label)**

`needs repro` is one of the five status labels required in Model Context Protocol (MCP) SDK repositories. It indicates that an issue contains insufficient information to reproduce it. Maintainers pick a single status label per issue and use this exact name in every repository. The other four status choices are `needs confirmation`, `ready for work`, `good first issue` and `help wanted`.